CLUE stands for Claude Looks Up Evidence. It is a detection and response platform that Jackie Bow's Detection Platform Engineering team at Anthropic built over several months. CLUE does not add another dashboard to the security stack. It offers a natural language interface powered by Claude, and it connects directly to Anthropic's internal systems through tool use.